**Q: Once our whole team is running shared skills and plugins with Claude, we've basically reached the top of Anthropic's maturity curve, correct?**

No, that is the second of four levels. Anthropic's guide "The AI Investment Firm" calls it "Team workflows": the team's expertise is written as skills and plugins that everyone runs. Two levels sit above it, "Department KPIs" and "Core business processes". To move up from team workflows, the guide lists three things for the firm to do. It connects Claude to the team's systems, it records baselines, and it builds evals (evaluations of the work Claude produces) from the team's real work. Those evals matter later, because the guide has a process advance once they indicate that the agent's work has met the owner's standard.